The `legal-builder-hub` plugin's `cold-start-interview` skill gives Claude extra text for users who pick role 3, non-lawyer without regular attorney access. It names the professional regulator's referral service as the fastest starting point for finding an attorney, solicitor, barrister or other authorised legal professional. The examples are the state bar in the US, the SRA/Bar Standards Board in England & Wales, and the Law Society in Scotland, NI, Ireland, Canada and Australia, or the local equivalent. Small businesses are pointed to local law school clinics and SCORE mentors, and individuals to legal aid organizations.